**One slow turn in a long Claude session**

If a single reply in a lengthy Claude API conversation takes longer because the earlier turns are being summarized before the answer begins, the user is waiting on the summary itself. That is the behavior of compaction set to fire at a token threshold: whichever request passes the limit does the summarizing ahead of its response. A value of 50K tokens is the smallest such limit the API allows.